Some Claude Code setups keep working in a Claude Enterprise organization while Anthropic's Business Associate Agreement (BAA) does not apply to them, so availability should not be read as coverage. Running Claude Code through Microsoft Foundry, Google Cloud's Agent Platform or Amazon Bedrock is in this group. Pointing it at a custom base URL or an LLM gateway is too. The group also includes the editor integrations, namely the JetBrains and VS Code extensions for Claude Code.